**The whole `--message` value is in shell single quotes, so a leading `@` in the text should be safe from `ant`, right?**

Shell quoting doesn't decide it. The `ant` CLI reads a leading `@` as a file reference in stdin documents and structured flag values, and the escape depends on the quotes inside the YAML or JSON itself:

- Double-quoted YAML or JSON: `"\\@username"`
- YAML with single quotes or no quotes: `\@username`

In this Messages API call the shell quotes are single, but the text value is double-quoted, so it takes two backslashes:

```bash
ant messages create \
  --model claude-opus-5-6 \
  --max-tokens 1024 \
  --message '{role: user, content: [{type: text, text: "\\@username"}]}'
```

The request then carries `@username` as text.